**How to fill in Sections 1 to 5 of the aia-generation default template**

When a team has no captured house structure, the aia-generation skill (ai-governance-legal plugin, anthropics/claude-for-legal) writes its AI impact assessment from a default template: an executive summary, nine numbered sections and a closing "Cite check" notice. The first five sections describe the system. Regulatory classification, AI policy consistency, Risks and mitigations, and Recommendation follow as Sections 6 to 9.

1. **System description.** Explain what the system does in plain English, not marketing language. Name the model or vendor. Choose a deployment mode (Assistive, Augmentative or Automated), an output type (text, score, classification, recommendation or action) and a status (Not started, Pilot or Production).
2. **Affected parties.** Record whether the system acts on employees, customers or third parties, how many people and how often, and any vulnerable groups in scope. For "Harm if wrong", give the most realistic worst case in specific terms.
3. **Data inputs.** List the actual fields used, because "user data" is not an acceptable entry. State whose personal data is involved, if any, and whether data leaves the perimeter for a vendor. Note whether company data was used in training, the model is a foundation model, or it was fine-tuned on a named dataset.
4. **Decision-making and oversight.** Mark human in the loop as Always, Nominally (rubber-stamp risk) or No. Describe the override mechanism and any appeal or correction route for affected parties, and name an owner.
5. **Accuracy and bias.** Label the error rate known, estimated or untested. Say whether errors are surfaced, logged and corrected, and whether bias testing was done, not done or not applicable.